After some manual reorganizing of his repository folders, Yusuf resumed an interrupted Claude Code session and found that it would not go back into the isolated directory it had been using.

That directory is a worktree, and Claude Code inspects it before returning a resumed session there. It verifies that the worktree is still a checkout separate from the main one, and it declines to re-enter a worktree that fails the check. For a git worktree like Yusuf's, the check reads the worktree's git metadata, so that is the thing to examine. Having no git metadata is not an automatic failure: a worktree without it, such as one created by a `WorktreeCreate` hook (which replaces the git logic for other version control systems), can pass the check, although Claude Code still refuses some cases.